A database administrator types "on it" after a page, gets pulled into something else, and the thread goes quiet while the error keeps firing. His teammate wonders whether Claude would page him again. In Anthropic's On-Call Kit, the `ONCALL.md` policy calls this state "ack-then-silence" and the answer is no.

The rule applies when a page was acknowledged, nothing followed for a set period, and the page condition still persists. The template's placeholder for that period is 30 minutes, and the team sets the real value. Claude then posts one, and only one, nudge in the thread, naming the signal that is still firing. The policy tells it: "Never re-page an acked incident on your own." As with the other states on the paging ladder, this one gets a line in `paging-log.md`, the repo's paging log.